**Reusing my chat default of `max_tokens=1024` for summaries**

*All my calls share one small output limit. Fine for on-demand compaction with Claude Opus 5.6?*

That is too tight. On an on-demand compaction request (beta, header `compact-2026-09-04`), `max_tokens` limits the entire call, and any thinking before the summary uses up part of it. A call that hits the limit returns no summary. Anthropic's Python example for `claude-opus-5-6` leaves room for a long one:

```python
response = client.beta.messages.create(
    model="claude-opus-5-6",
    max_tokens=16000,
    betas=["compact-2026-09-04"],
    messages=history,
    compaction={"type": "summarize"},
)
```

Here `client` is `anthropic.Anthropic()` and `history` is your message list. Claude Opus 5.6 writes long summaries, so treat 16,000 as the minimum on that model. At the `xhigh` or `max` effort level, use at least 64,000 and stream the response.